Emre Yamangil, Principal Machine Learning Engineer at EvenUp, said in Anthropic's customer case study that personal injury work extends beyond the demand, one of the documents EvenUp's platform drafts for firms. His words were: "The case doesn't end when the demand goes out, and neither does the opportunity to save a firm time on it." EvenUp's Claude-based platform is used by firms across the case lifecycle.